**What has to be true about my bucket before a workspace will accept it over the Admin API?**

Under Enterprise Frontier Safeguards (EFS, in beta), the bucket must be activated, and `external_storage_id` must name External Storage (Anthropic's record of your bucket) in your own organization. Miss either one and the attach request fails with `storage_not_attachable`. Activate the bucket or correct the ID, then send the request again. Activation in Python:

```python
client = anthropic.Anthropic()

storage = client.beta.organization.external_storage.activate(
    "estrg_01SDCCSbTxrXDpWc1phhtcfK"
)

print(f"status: {storage.status.type}")
```

A status of `available` means the bucket is ready to attach. If the `storage_not_attachable` error's `message` gives some other reason, contact your Anthropic account team.